**A success result with zero turns and no `terminal_reason`**

In the TypeScript Agent SDK, a result can report `is_error: false` and `num_turns: 0`, echo your message's `uuid`, and lack `terminal_reason` altogether. Claude Code produces this shape when a hook prevented a message from running as it was about to open its own turn. The explanation, either a block message or a stop message, is found in the `result` field. The hook involved is `UserPromptSubmit`, having blocked the message or returned `continue: false`.

```typescript
function hookMessage(r: { result: string }) {
  // no terminal_reason here: the block or stop message is in result
  return r.result;
}
```